**I'd guess adapting Adam Ward's sales digest for Anthropic's BDRs meant rewriting the prompt from scratch. Was that the case?**

No. When the business development representatives (BDRs) wanted their own version of the Claude Code digest, Ward's team duplicated the existing prompt and changed one field. That edit was needed because BDRs map to accounts through a different relationship in the CRM than account reps do. The prompt structure and content rules carried over unchanged, and the BDRs were live within two days. Ward later did the same for Anthropic's customer success and alliance teams.